Suppose Claude reports a refused request, and it was your workload identity provider that turned down the token. Three values are worth checking, in this order: first the organization ID, then the issuer URL and the allowed audience. The organization ID leads because, for a Google Cloud identity connection in Claude Tag, a token refused by the provider usually failed the rule that contains that ID and filters incoming tokens, namely the provider's attribute condition.